**Collected some tokens from live refusals. Can I queue the retries as a batch?**

*Idea: take refusals from real-time Claude traffic, save each `fallback_credit_token`, and submit the retries through batch processing.*

That plan won't get the credit, because batch processing doesn't redeem fallback credit tokens. It doesn't issue them either, so a refusal inside a batch comes without one. Fallback credit is the Messages API beta that lets a retry on another model pay the cache read price for what the refusing model read from its cache. To use it, send the `fallback-credit-2026-07-01` beta on both the first request and the retry, and send the retry as a regular Messages API request to a permitted fallback model within 5 minutes of the refusal.